A scientist keeps her simulation code on a lab server and normally works on it over SSH. A colleague on a managed Windows laptop does everything inside Ubuntu under Windows Subsystem for Linux (WSL). Both want Claude to work where their code lives, and neither option is available.

In Claude Desktop on Claude for Government, Code sessions (the software development mode) run on the local workstation by default. Remote sessions over SSH stay off until the agency allows specific hosts in Claude Code's managed settings on the device, so the scientist needs her IT team to add the lab server there. For her colleague, Code sessions inside a WSL distribution are off by default on Windows devices set up through device management. As configured, both can run Code sessions against folders on the local workstation.